**Q: We're a small clinic on the Claude Team plan. Can we turn on HIPAA so staff can work with patient records?**

Not on Team. Anthropic's HIPAA-ready version of Claude, meant for organizations that choose to process protected health information (PHI) through Claude, is available only on Enterprise plans. Both kinds of Enterprise plan qualify: the self-serve one and the sales-assisted one. Team plans can't enable HIPAA, and neither can the individual plans, which are Free, Pro, Max, and Ultra. Your clinic would need to be on an Enterprise plan before the HIPAA-ready offering becomes an option, so upgrading individual staff to Max or Ultra would not get you there.